**HTTP hooks in Claude Code**

An HTTP hook, declared with `type: "http"`, makes Claude Code POST event data to an HTTP endpoint instead of running a shell command. The endpoint receives the same JSON that a command hook would read on stdin, and it returns results in the HTTP response body using the same JSON output format as command hooks. This type is useful when a web server, cloud function or external service should own the hook logic, with a team's shared audit service as a typical case.